`chronograph-budget-vs-actuals-variance` is a component of Chronograph GP, a Claude marketplace plugin for private capital general partner teams. Using Chronograph company metrics, it compares a portfolio company's operating actuals against its budget or plan and computes the variances between them. It also flags companies that are off plan and rolls the results up to the fund.